**Q: Possible security hole in the Bedrock edition of Anthropic's Prompt Engineering Interactive Tutorial. File a GitHub issue like any other bug?**

No. The contributing guidelines for the Amazon Bedrock edition, in the anthropics/courses repository, say explicitly not to create a public GitHub issue for a potential security issue. They ask you to notify AWS/Amazon Security instead, through the AWS vulnerability reporting page at http://aws.amazon.com/security/vulnerability-reporting/. The request covers *potential* security issues, so it applies to your case even though you only suspect a problem. The GitHub issue tracker remains the channel for ordinary bug reports and feature requests.